**Two similar notices, two different fixes**

Olumide runs the servers for a small game studio. Two developers using Claude Desktop on different remote machines lost attachments and previews, and each forwarded a notice.

Both are in SSH remote sessions, where Claude Desktop runs Claude Code on the host, and both lack working SFTP. The notice's second sentence identifies the repair.

The first notice says "turn on SFTP". Olumide enables `Subsystem sftp` in that server's `sshd_config` and reloads the SSH server.

The second says "see why SFTP doesn't start". In a terminal on the developer's device, he runs `sftp` with the same host:

```bash
sftp <host>
```

The output shows what stops SFTP, and he fixes that on the host. Afterwards, each developer quits and reopens Claude Desktop and starts a new session.